Existing `pause_turn` handling code on the Claude API can start failing with a 400 error after one beta feature is switched on. A continuation request that has the feature enabled is expected to carry the resumption token of the paused response, and one that lacks the token may be rejected. The feature in question is Resumable Messages, and the token rule applies to requests that enable it.